The Add Widget list on iPhone or iPad can lack custom Claude widgets (beta on Pro, Max, and Ultra) for two reasons. If Claude is absent entirely, iOS is hiding the widgets of an app that requires Face ID or Touch ID; touch and hold the Claude icon and tap "Don't Require Face ID." If Claude appears without Widgets, update to iOS 26.4 or iPadOS 26.4 or later and update the Claude app. Separately, "This widget isn't available for this account" means the plan doesn't include widgets.